**Q: I replayed our test conversations against Claude Haiku 5.5 and no thinking blocks were dropped. Are we done, or did I miss something?**

Check one more number: replayed-thinking coverage, which shows how much of your test slice actually sent thinking blocks back. The Claude API's preserved-thinking check compares replayed blocks with the conversation that produced them, so a slice that replays little thinking gives it little to test. If the slice replayed thinking on most turns and nothing was dropped, "no changes recommended" is a successful result, and you should report it plainly. For this reason a baseline tracks coverage alongside break share (the fraction of conversations with a break) and the first-break turn distribution.